**Output limit for a valid Bash result in Claude Code**

The valid-result output limit decides how much of a successful Bash command's output, such as one that exits 0, reaches Claude inline in Claude Code. By default it is roughly 30,000 characters. Beyond that, Claude receives the path of a file saved to the session directory along with a preview. The file is truncated past 64 MiB, and in a local session the preview runs up to 2,000 characters. Claude can read or search the file to see the rest.